The dcf-model skill, included in the model-builder plugin of Anthropic's financial-services repository, adjusts borrowing costs for tax before they enter the weighted average cost of capital (WACC):

```
After-Tax Cost of Debt = Pre-Tax Cost of Debt × (1 - Tax Rate)
```

It lists three ways for Claude to determine the pre-tax cost of debt: the company's credit rating, if one is available; the current yield on the company's bonds; or interest expense divided by total debt, taken from the financials.